**Why a passing check still leads to a permission prompt**

Devon, a QA engineer, wrote a script that vets each command Claude Code wants to run and finishes with `exit 0` when the command looks safe. He expected safe commands to go straight through, yet Claude Code still asks him to approve some of them.

His script is a `PreToolUse` hook, which Claude Code runs before a tool call executes, and it is behaving as designed. Exit code 0 reports no objection. It is not an approval. After a `PreToolUse` hook exits 0, the tool call continues through the normal permission flow.

To skip the interactive prompt, the hook has to exit 0 and also print a JSON decision to stdout:

```json
{"hookSpecificOutput": {"hookEventName": "PreToolUse", "permissionDecision": "allow"}}
```

Even with `"allow"`, deny and ask rules still apply, and certain prompts remain, such as those for reads from network paths.